Prompt caching charges on the Claude API fall into three categories. Cache writes are billed when new content is stored, at 25 percent more than base input tokens for the 5-minute TTL (the entry's lifetime). Cache reads are billed when stored content is used, at a fraction of the base input price that differs by model. Regular input tokens cover any content that is not cached. The `cache_control` breakpoints that mark content for caching add no charge.